**Checking that a skill loads at the right moments**

To confirm that a Claude skill loads when it is wanted and stays out otherwise, an author writes two lists of queries. One list, headed "Should trigger", holds obvious tasks and reworded versions of them, such as "I need to create a project in ProjectHub" for a sample ProjectHub skill. The other, headed "Should NOT trigger", holds unrelated topics, such as "What's the weather in San Francisco?" Anthropic's Complete Guide to Building Skills for Claude calls these checks triggering tests.